To cover as much brand material as possible, a search across nine platforms starts where coverage is broadest, with Notion AI Search, which federates across connected sources. Document stores follow: Confluence second, Google Drive third, Box fourth and SharePoint/OneDrive fifth. Slack is sixth, Gong seventh, Granola eighth and Figma last. That sequence is the one laid out in the discover-brand skill, in the Brand Voice plugin that Tribe AI built for Claude Cowork.